**What to tell a customer on approval day**

*From a product manager:* Good news came in: Anthropic approved one of our end customers for zero data retention (ZDR) on Covered Models. I'm drafting an email saying they're covered from the moment of approval. Accurate?

*Answer:* No, that wording is wrong. Approval alone doesn't apply ZDR; it applies only after you move the traffic. Your Claude API setup has two workspaces, one with ZDR for approved end customers and one with 30-day retention for everyone else. Once `data_retention_exemption.status` on the customer's user profile is `active`, send their requests through the ZDR workspace. Tell the customer that ZDR begins only after that move. If they also serve Claude to their own customers, move only their internal use.